**Q: My understanding is that when a safeguard flags a message, Claude Code retries with the same model before trying anything else. Still true?**

That describes the earlier behavior. Claude Code 2.1.361 (January 6, 2027) changed it: when a safeguard flags a message, Claude Code now switches to the fallback model at once in most cases, instead of first asking the same model again. The fallback model is the other model that Claude Code turns to in this situation.

Two qualifications apply. The immediate switch was described as happening "in most cases," so it isn't guaranteed every time. And if there is no fallback model, the turn ends.